# How to inline the ext-apps bundle into an MCP-app widget

Use this procedure from the `build-mcp-app` skill (part of Anthropic's `mcp-server-dev` plugin) when a widget shows up as a blank rectangle with no error. The cause is the iframe's Content Security Policy: `script-src` blocks esm.sh from fetching the transitive `@modelcontextprotocol/sdk` dependencies. Shipping the code inside the HTML avoids that fetch.

**Step 1: locate the bundle.** `@modelcontextprotocol/ext-apps` includes a self-contained browser build of about 300KB at its `app-with-deps` export. The file is minified ESM that ends in `export{…}`.

**Step 2: convert the export into a global.** At build time, rewrite the final export statement as `globalThis.ExtApps={…}`, pairing each exported name with its local name, so an inline `<script type="module">` block can use it.

**Step 3: substitute it for the placeholder.**

```ts
import { readFileSync } from "node:fs";
import { createRequire } from "node:module";
const require = createRequire(import.meta.url);

const bundle = readFileSync(
  require.resolve("@modelcontextprotocol/ext-apps/app-with-deps"),
  "utf8",
).replace(/export\{([^}]+)\};?\s*$/, (_, body) =>
  "globalThis.ExtApps={" +
  body.split(",").map((pair) => {
    const [local, exported] = pair.split(" as ").map((s) => s.trim());
    return `${exported ?? local}:${local}`;
  }).join(",") + "};",
);

const widgetHtml = readFileSync("./widgets/widget.html", "utf8")
  .replace("/*__EXT_APPS_BUNDLE__*/", () => bundle);
```

Keep the replacer as a function, `() => bundle`. With a plain string replacement, `String.replace` gives special meaning to `$…` sequences, and the minified bundle contains many of them.

**Step 4: read the global in the widget.** The HTML holds the placeholder comment, pulls `App` from `globalThis.ExtApps`, and constructs it inside an async immediately invoked function:

```html
<script type="module">
/*__EXT_APPS_BUNDLE__*/
const { App } = globalThis.ExtApps;
(async () => {
  const app = new App({ name: "…", version: "…" }, {});
  // …
})();
</script>
```